A toy manufacturer's engineer is writing a pre-flight checklist on a freshly issued laptop. Claude reads parts inventory through three deployments: one Helm, one Docker Compose and one Argo CD. What has to be on hand?

Replacing the certificate authority (CA) of a Claude Enterprise MCP tunnel needs a terminal with OpenSSL 3 and access to each install. For `helm upgrade`, it also needs the chart version and digest from your records, or a recovered digest. An Owner and room under the two-CA limit complete the list.

Unless a step says otherwise:

* Helm commands use `values.yaml` and the name `mcp-tunnel`. An install with another name substitutes it in every step and command.
* Docker Compose commands run in the install's deployment directory.
* Argo CD and `kubectl apply` (including Kustomize) follow the Helm instructions wherever the tool has no instructions of its own.